**Worked example: reading a Seedance job against the @quickdesign/cli roadmap**

Suppose a marketer wants a video made from a product photo using @quickdesign/cli, the MIT-licensed command-line interface for QuickDesign. The README shows a job that is started first and collected later:

```bash
# start (returns immediately)
JOB=$(quickdesign video generate --provider seedance \
  --image https://cdn/foo.jpg --prompt "..." | jq -r '.request_id')

quickdesign video wait seedance "$JOB" --timeout 1800000 -o ./out.mp4
```

**Step 1: is the command finished work?** The README roadmap places `video` in v0.2 and marks that version complete. The entry names Sora 2, Kling, Seedance 2.0 (reference-to-video included) and UGC, as well as upscale, so the Seedance job falls inside it.

**Step 2: what does `--image` point to?** In this example the value is a URL. Passing a path on the marketer's own machine, in the form `--image ./foo.jpg`, is what the roadmap calls a local-file source. That feature is planned for v0.4, where the file would be auto-uploaded to R2. Because v0.4 has no completion mark, the roadmap does not present local paths as finished.

**Step 3: which neighbouring commands came with it?** Three more groups belong to the same completed v0.2 entry. With `brand`, the marketer can scrape a website or run Brand DNA over SSE, the Claude-streamed extraction of voice, audience and offer. With `ad-creator`, a product URL becomes a single ad concept or an Advantage+ batch, which fans out 16 concepts. With `design`, saved creatives can be listed, fetched, deleted or downloaded, PostgREST-direct; that group requires `QUICKDESIGN_SUPABASE_ANON_KEY`.